**When a Slack thread outgrows its Claude Tag session**

One session of Claude Tag, which is Claude working in Slack, can hold only so much conversation. A thread that grows past that capacity never comes back under it, and no number of retries there will succeed. Claude reports this state in the thread with a message that opens "This conversation is too long for me to process" and asks the user to "start a new thread to continue."